Fast mode covers both 5.2 models in Messages API requests. For Claude Fable 5.2, it runs on the Claude API, on Claude Models on Google Cloud (Anthropic managed), on Claude Models on Google Cloud (Google managed), and on Claude in Microsoft Foundry, where it applies to deployments hosted on Anthropic. Claude Mythos 5.2 has fast mode as well; that model's platforms are listed separately in the fast mode availability information.